Planning a week of hikes is slow in one trail-planner app, because its agent asks for conditions on a single trail, waits for the answer, then asks about the next. None of those lookups depends on another.

A turn-scoped reminder can encourage Claude to request them together. It is a system message that the model receives only until the next `user` message, available in beta in the Claude Messages API with the header `mid-conversation-system-clear-at-2026-08-21`. Append it after the `user` message containing the `tool_result` blocks:

```json
{
  "role": "system",
  "clear_at": "next_user_message",
  "content": "First privately list what you need next; then request every item that doesn't depend on another's result in this one response."
}
```

Return all of the round's tool results in one user message, which clears this copy, and add a fresh copy when needed. On Claude Sonnet 5.5, a reminder after every tool result might be ignored, so send it less often.